**Why reasoning varies so much between two questions**

A farm co-op's member assistant shows nearly zero reasoning for "When does the depot open?" and far more for "Should I lease or buy this seeder?" The developer wants to know whether such a gap is normal before estimating usage.

It is how adaptive thinking works on the Claude API. With `thinking={"type": "adaptive"}`, Claude weighs two things: how complex the input is, and whether reasoning would make the answer better. Simple facts may get no thinking block, while multistep problems get long ones.

One test at the default effort (the setting for how readily Claude thinks) gives a sense of scale. Asking about a capital city used 0–6 thinking tokens. A pricing problem with two options used 90–163. Those figures come from a single test, so the developer should track `thinking_tokens` in response usage across the co-op's real traffic.